`anthropic.HUMAN_PROMPT` and `anthropic.AI_PROMPT` are two constants that the `anthropic` Python SDK provided in 0.x and removed in 1.x. Any import of either one, and any reference to them, breaks once a project upgrades. Neither constant was given a new name, so a search-and-replace to another SDK identifier cannot repair code that uses them.